**Fable scored highest on known bugs in the pr-review-crew results. Why isn't it the default?**

The reason is how long its model calls are kept. In the tests run by the authors of the claude-quickstarts pull request review crew, on 98 pull requests, the plain Fable session fixed 55.0 of 73 known bugs. That is a few more than the 52.7 fixed by Balanced, the default setup. The authors say it isn't the default because Fable's model calls are kept at least 30 days.

On the other measures, the plain Fable session fixed 110.0 other real faults that weren't on the known list, compared with 117.3 for Balanced, and it cost $1.39 a pull request, compared with $1.03. All of these figures are means over runs.